**Q: Where do I look up the ID for `anthropic-workspace-id`? I listed workspaces through the API and the default one wasn't there.**

There are two places to find a workspace's `wrkspc_` ID, and they treat the default workspace differently. In the Claude Console, the Workspaces page at `platform.claude.com/settings/workspaces` has an **ID** column, and the default workspace is among those listed. In the Admin API, List Workspaces gives you IDs as well, but it returns the default workspace only when you pass `include_default=true`. Repeat your call with that parameter, or read the value from the Console, and then send it in the `anthropic-workspace-id` header of your Claude API requests.